Ravi built demo code for his Model Context Protocol (MCP) proposal. It runs on his laptop, handles the happy path, and has no setup notes. He asks a teammate whether it is ready to attach.

His teammate points him to what a prototype for a Specification Enhancement Proposal (SEP) should accomplish. It should demonstrate that the core functionality works as the SEP describes and that the API design is practical and ergonomic to use. It should bring edge cases and implementation problems to light, so Ravi's happy-path demo needs more exercising. Reviewers should also be able to run it from setup instructions included with it, which means he has to write those. The code does not have to reach production quality.